# Checklist before launching a full eval of a Claude app

Work through these checks when using `/claude-api build-eval` from the claude-api skill. The runner is the script that feeds each input to the app and records the result.

**1. Confirm that the runner goes through the app.** Copying the system prompt and model string into a fresh Claude API call tests the wrong thing. Retry logic, tool wiring, context assembly and whatever else happens between an input arriving and Claude being called must be part of what the eval exercises.

**2. Choose the invocation closest to production that is safe to repeat N times in a row.** There are three candidates:

- The app's real entry point, called directly.
- The real prod API or endpoint, called with test or mock user IDs. The code path is real, while the activity is attributed to a test account, which keeps it isolated and easy to clean up.
- A thin test-mode wrapper around the entry point. It mocks only the dependencies that touch production (DB writes, outbound emails, external side effects) and leaves everything else real.

**3. Run a pilot.** Use the full set if it is cheap and a handful of inputs if it is not.

**4. Open the row that the pilot wrote.** The printed score is not enough. Check that `model`, `usage`, the trace file and any guardrail fields that the user picked are present and non-trivial.

**5. Fix gaps now.** A field that is missing or zero on the pilot row will be missing or zero on all N cases, and it usually cannot be reconstructed after the full run. Keep fixing the runner until one row is complete.

**6. Plan the hand-off.** The user is shown the generated `report.html`, not raw JSON and not a hand-rolled HTML page.